**`workflowKeywordTriggerEnabled` in Claude Code**

`workflowKeywordTriggerEnabled` is a Boolean Claude Code setting that decides whether the keyword `ultracode`, typed in a prompt, triggers a dynamic workflow. Its default is `true`, so the keyword starts a workflow unless you change it. With `false`, you can type the word and no workflow is triggered. The key is accepted in any settings file: user, project, local, or managed. The `/config` menu lists it as **Ultracode keyword trigger**.

```json
{
  "workflowKeywordTriggerEnabled": false
}
```